Step 3 of the Claude for Manufacturing `onboarding` skill, "Export folder and dropped files", sets up the plugin's data foundation. The skill says that foundation is not "connect to the MES." It is a folder where the plant's existing scheduled exports already land. Claude is told to list the files there, infer what each one is from its headers, and have the user confirm each one, never accepting the inference alone. The refresh cadence and coverage window are recorded for every file.